A regional logistics company has Claude switched off for its whole Slack workspace, but the dispatch team wants to try it in their one channel. Their systems administrator, Tomás, wonders whether he must first change the workspace.

He does not. In the Anthropic Terraform provider (public beta), the `anthropic_beta_claude_tag_slack_channel` resource represents a Slack channel set up for Claude Tag, and its Boolean `settings.enabled` says whether Claude is on. A value of `true` on a channel turns Claude on in that channel even when its workspace stores `false`. Null clears the setting, and a cleared setting is inherited.

Tomás writes the value on the dispatch channel alone:

```terraform
resource "anthropic_beta_claude_tag_slack_channel" "dispatch" {
  slack = {
    channel_id   = "C0456EFGH"
    workspace_id = "T0123ABCD"
  }
  settings = {
    enabled = true
  }
}
```

If the channel is already set up, the first apply also clears any stored `instructions`, `model`, `environment_id` and `guest_policy` that this block omits.